**Worked example: checking TestDino access with testdino-health**

A developer has added TestDino's hosted remote MCP server to their agent's MCP config:

```json
{
  "mcpServers": {
    "testdino": {
      "url": "https://mcp.testdino.com"
    }
  }
}
```

After reloading the client and starting a new chat, they send the verification prompt from the TestDino plugin's README:

```text
Use the TestDino connector. Call health and tell me which projects I have access to.
```

Listing projects is one of the jobs of testdino-health, a skill in the TestDino plugin in the anthropics/claude-plugins-community GitHub repository. The same skill covers checking the connection, validating the user's PAT (personal access token), discovering organizations and finding the right `projectId`, which identifies a TestDino project.

TestDino's `health` tool confirms whether the PAT validates, what the connection status is, which organizations and projects are accessible, and which modules each project has available. From that response, the skill directs Claude to extract the correct organization and project.

Suppose the response leaves only one possible target. No question is needed, since the skill permits asking only when ambiguity remains after `health`. Suppose instead that several projects are listed and nothing the developer has said points to one of them. This is the case in which Claude is told to ask which organization or project the developer wants.

In both cases the conversation ends up with a chosen `projectId`. If the developer later asks about a flaky test in that project, the skill's instruction is to carry the same `projectId` forward, as it applies for the rest of the conversation.